**Sorting cards: billed or not billed under server-side fallback?**

Each card describes one attempt, meaning one model's try at a request, under server-side fallback. This beta feature (header `server-side-fallback-2026-07-01`) of the Claude API and Claude Models on Google Cloud (Anthropic managed) retries a refused request on another model. Sort each card before reading its verdict.

*Card A.* The fallback model produced the message that came back.
Verdict: billed. An attempt that answers always is.

*Card B.* The first model wrote several sentences and then declined.
Verdict: billed, because it declined partway through its output.

*Card C.* The first model declined with `output_tokens` at 0. Its entry in `usage.iterations`, the per-attempt record in the response, shows 900 input tokens.
Verdict: undecided from this card alone. Declined attempts report their tokens regardless of billing, so the 900 proves nothing about a charge. A decline with no output is billed only in the billed categories. To settle it, find the `fallback` block that follows this attempt in the response, read `trigger.category`, and check whether that category is a billed one.

*Card D.* On a later turn that still carried `fallbacks`, sticky routing skipped the first model.
Verdict: not billed.

*Card E.* An attempt couldn't start.
Verdict: not billed, the same as a skipped attempt.

Cards B and C are the pair most easily confused. Both are declines and both report token counts, but B is charged outright, while C's charge depends on the category on the `fallback` block that comes after it.